A balance that climbs from $260 in one cycle to $360 in the next can be explained by a single new Premium seat. Three Standard seats at $20 plus two Premium seats at $100 come to $260, and a third Premium seat adds $100 starting with the following deposit. The amount changes this way because the monthly API credit on a Claude Team plan is recalculated from current seats at every deposit, within a $500 monthly cap.